A developer at a tutoring nonprofit wants a language model to grade lesson materials automatically and asks how much assembly is involved. The rubrics in the GitHub repository anthropics/k12-teacher-skills can be run with an LLM as judge, meaning a model does the scoring. The evals README says this takes some manual setup, or the rubrics can be fed into an existing eval harness.

There are two steps. First, the developer starts with a set of lesson materials; the skills in the repository can generate a new set. Second, he passes three things to an LLM: the lesson materials, the associated rubric CSVs, and a judge prompt. That prompt instructs the model to score the materials as either `0` or `1` against each rubric criterion. The README also supplies a system prompt he can use to set up the judge.